**We already trust one in-house CA on self-hosted Claude Managed Agents. Now a second MCP host shows up, signed by a different in-house CA. Start from scratch?**

Extend what you have. On Kubernetes, if the server values file sets `server.trustedCA.configMapName`, add the new authority's certificate to that ConfigMap's `ca.pem`. On Docker Compose, if `.env` sets `SSL_CERT_FILE`, add the certificate to the file that variable names.

Sequence matters for any Model Context Protocol (MCP) host signed by a private certificate authority (CA). Save the authority's certificate as `ca.pem` and give it to your self-hosted server first. Allowing the host in the settings file and applying that change come afterward.